A pottery-supply store's developer has set up his shell so that his client talks to a just-restored self-hosted Claude Managed Agents server on Docker Compose. Next he wants to bring up a service from the same prompt, since the window is already open.

He shouldn't run `docker compose` in that shell at all. Compose would pass the client's variables to the server. The restore keeps two terminals with separate jobs:

- **First terminal:** This one runs Compose commands, such as `docker compose up --build -d cma-server` to start the server and, later, `docker compose up --build -d` to start the rest of the stack.
- **Second terminal:** The client is pointed at the server here, and record corrections happen here, including `cma-server-admin` commands for environment keys.

Whenever a Compose command is needed, he switches back to the first terminal.